Some time ago a pharmacologist tried an AI on a hard research question, found it lacking, and has limited it to proofreading ever since. A younger colleague tells him his impression may be out of date, and he admits he has no current sense of what these systems can manage.

The Claude Academy course AI Fluency for Scientists (beta) includes a section for his situation, "Find the edge of Claude's evolving capabilities." Its premise is that AI capabilities are advancing rapidly, so being truly AI literate means staying adaptive, keeping an experimental mindset and learning to think bigger about what is possible. Working through it gives him a first-hand sense of how far AI can go today. He also leaves with a more ambitious version of one of his own ideas.